The chat bubble in a music-theory tutor is filled from `response.content[0].text`, a line that TypeScript rejects. The app also has long lessons summarized on the server, so its responses can contain more than prose.

That summarizing is compaction, a Claude API beta on Fable / Mythos 5/5.1/5.2, Opus 4.6+ and Sonnet 4.6+. A response from `client.beta.messages.create` may hold a `compaction` block as well as text, so the reply is selected by its type and not by its position:

```typescript
const textBlock = response.content.find(
  (b): b is Anthropic.Beta.BetaTextBlock => b.type === "text",
);
return textBlock?.text ?? "";
```

The type predicate tells the compiler that a match is an `Anthropic.Beta.BetaTextBlock`, which makes `.text` accessible. If no text block is found, `?? ""` returns an empty string. This value is for display; the history still receives all of `response.content`, because the `compaction` block must be passed back.